Roofing crews can't work in rain, so a contractor's scheduling app needs live conditions before it plans the day. The developer's prompt says "ALWAYS check the weather," but a guarantee would be better.

Forced tool use on the Claude Messages API supplies one. Define the tool in `tools` and name it in `tool_choice`, as in this Python SDK call on Claude Opus 5:

```python
client = anthropic.Anthropic()

tools = [{
    "name": "get_weather",
    "description": "Get the current weather in a given location",
    "input_schema": {
        "type": "object",
        "properties": {"location": {"type": "string"}},
        "required": ["location"],
    },
}]

response = client.messages.create(
    model="claude-opus-5",
    max_tokens=1024,
    tools=tools,
    tool_choice={"type": "tool", "name": "get_weather"},
    messages=[{"role": "user", "content": "What's the weather like in San Francisco?"}],
)
```

Teammates in other languages spell the parameter `toolChoice` (Java, PHP) or `ToolChoice` (C#, Go). The model must accept forcing: Claude Opus 5.6, Opus 5.5, Sonnet 5.6, Sonnet 5.5, Fable 5.2, Fable 5.1, Mythos 5.2 and Mythos 5.1 answer with a 400 error.